**Eraser in the Claude marketplace: which tools, and how many?**

Ten. The Eraser listing in the Claude marketplace, which lets Claude work with diagrams, documents and files in an Eraser workspace, names these tools in this order:

- `get`
- `list`
- `search`
- `generate`
- `generateEdit`
- `create`
- `update`
- `delete`
- `export`
- `selectTeam`

Eight of the names are single lowercase words, while `generateEdit` and `selectTeam` each have a capital letter in the middle. Note that `generate` and `create` are separate tools, as are `generateEdit` and `update`. The set also includes `delete` and `export`.